**Q: I assumed Inference hooks are only for blocking things. We just want a live copy of our Claude conversations. Wrong tool?**

Inference hooks handle that too, provided you are a Claude Enterprise organization, the only kind with access. The endpoint Anthropic calls, known as the AI security server, doesn't have to police anything. Run it as an always-allow archive: for every frame (the request payload Anthropic posts to you), respond unconditionally with this verdict and HTTP status 200:

```json
{"action": "allow"}
```

Once the response has gone out, persist the frame. For each governed request, Anthropic's signed `POST` carries the conversation transcript, so you capture transcripts in real time while your server denies nothing. Plan storage with size in mind, since transcripts can be megabytes.